**Kickoff brief: a spreadsheet-auditing agent with Claude thinking**

Before the first sprint, the team building a spreadsheet-auditing agent on the Claude API settled four points.

*Does the job suit thinking?* Thinking is the work Claude does before it replies, and its benefit is largest when an answer rests on steps: math, coding, analysis, and agent work. Tracing a wrong total through formulas with tools fits that description well. The agent's side task of tagging each sheet as "budget" or "invoice" doesn't. A short label or a lookup gains little, and Claude thinks little about it.

*Which models can we pick from?* The team wants a 5.x model. Thinking is supported on these:

- `claude-opus-5-6`, `claude-opus-5-5`, `claude-opus-5`
- `claude-sonnet-5-6`, `claude-sonnet-5-5`, `claude-sonnet-5`
- `claude-haiku-5-5`
- `claude-fable-5-2`, `claude-fable-5-1`, `claude-fable-5`
- `claude-mythos-5-2`, `claude-mythos-5-1`, `claude-mythos-5`

`claude-mythos-preview` supports it as well.

*How mature is the feature?* Its status is stable. For the project record, it is also ZDR (zero data retention) eligible, though restrictions apply to Covered Models.

*What must we build to support it?* Storage for thinking blocks, the parts of a response that represent Claude's thinking. During a tool loop, while Claude calls the cell-reading tool and the application returns results, the blocks must be saved and sent back to the API. For turns outside a loop, sending them is recommended but not mandatory, because the models that keep earlier blocks build on that reasoning. The team chose a single rule that satisfies both cases: store every thinking block and return it on later requests.